`MessageAccumulator` cannot hand back a result for a Claude stream that was abandoned midway. The class, part of the Anthropic Java SDK, builds the final `Message` out of stream events, and its `message()` method throws unless the stream was read to its end.

```java
Message message = accumulator.message(); // throws unless the stream was read to its end
```

Code that wants the stop reason, usage or tool calls from the accumulator therefore has to keep consuming `streamResponse.stream()` through the last event.